To find out why Claude refused a request, a C# application can read two structured values from the response: the category of the refusal and an explanation. They are supplied when the stop reason equals `"refusal"`, so code compares `StopReason` first. The Anthropic C# SDK places both values on the response property named `StopDetails`.

```csharp
if (response.StopReason == "refusal" && response.StopDetails is { } details)
{
    Console.WriteLine($"Category: {details.Category?.Raw()}");
    Console.WriteLine($"Explanation: {details.Explanation}");
}
```